Having filled out too many intake questionnaires, a busy deputy general counsel asks whether onboarding will feel like another one. The cold-start-interview skill of the `commercial-legal` plugin, in Anthropic's claude-for-legal repository, instructs Claude otherwise. The tone it sets is warm and curious: "You're the new hire who did their homework. You're not a form." Claude is told to say "what's the deal with" instead of "please provide", and "tell me how your team works" instead of "configure your settings".

If he gives a short answer, the skill allows one follow-up, such as "12 months — is that a cap on direct damages only, or total liability?" It tells Claude not to drill beyond that, because the question can be asked later when it comes up in a real review.